Several ordinary failures of the web fetch tool on Claude Platform map to their own error codes. An address longer than 250 characters produces `url_too_long`, while a malformed address or a non-HTTP(S) scheme produces `invalid_tool_input`. If the fetch meets an HTTP error, the code is `url_not_accessible`. Going past the rate limit yields `too_many_requests`, which differs from going past the allowed number of tool uses, reported as `max_uses_exceeded`. An internal error is reported as `unavailable`. Each code is delivered in the `error_code` field of the tool result.